**Postmortem: rejected requests in a TypeScript browser agent**

**Background.** A team built a price-checking agent on the Claude API's browser toolset (`browser_toolset_20260801`), in which Claude requests browser actions and the application executes them. The team wrote its own TypeScript loop to process the calls.

**Symptom.** Whenever an action failed partway through a turn, the following request to the API was rejected.

**Cause.** The loop exited at the first failure and sent `tool_result` blocks only for the calls it had attempted. Stopping was correct. Leaving the remaining calls unanswered was the bug, because the next `user` message must contain one `tool_result` for every call in the turn.

**Fix.** The loop now follows these rules:

- Calls execute in the order Claude issued them.
- Every result echoes `"toolset_name": "browser"`.
- The failing call's result has `is_error: true` and describes what went wrong.
- No action after the failure is executed.
- Each skipped call gets `is_error: true` and this text, character for character: `Not executed: an earlier action in this turn failed.`

**A second defect found in review.** One draft of the fix answered skipped calls with "Skipped." That draft was corrected to use the exact sentence above.

**Follow-up.** The team opened a ticket to evaluate the SDK's browser toolset class. It is in beta, the tool runner can drive it, and it is the recommended place to start in both TypeScript and Python.